A rooftop cinema wants its Claude assistant to check the weather before an evening screening. The city must always be known, but most visitors never say which temperature scale they prefer. The developer went looking for an "optional" flag to put on that second input.

In a Claude API tool definition, a parameter becomes optional by being left out of the `required` array of `input_schema`, the JSON Schema for the tool's inputs. A `get_weather` tool shows the pattern:

```json
"input_schema": {
  "type": "object",
  "properties": {
    "location": {"type": "string", "description": "City and state, e.g., San Francisco, CA"},
    "unit": {"type": "string", "enum": ["celsius", "fahrenheit"], "description": "Temperature unit"}
  },
  "required": ["location"]
}
```

Here `location` is mandatory and `unit` is optional. Only parameters the tool truly needs belong in `required`. The others should stay optional and have defaults, so the cinema picks one unit to use whenever none is supplied.